The IT director of a mid-sized retailer hears that Claude Code can now run on a company's own servers and assumes that must be the better choice. She has no spare engineers and no particular network or tooling requirement pushing her that way.

Anthropic's guidance points her elsewhere. For most enterprises, Anthropic strongly recommends its hosted Claude Code offering, because it is operationally simple and leaves no infrastructure to run or maintain. Self-hosted environments, which run sessions on an organization's own infrastructure, are meant for teams whose network, tooling or compliance requirements call for keeping agent execution on infrastructure they control. Anthropic also says that teams taking that route should plan to staff engineering to own setup and ongoing maintenance. Lacking both the requirement and the staff, the director fits the hosted offering.